An archivist at a local museum scanned a stack of typed letters into a PDF and now wants the words as text. Anthropic's pdf skill, in the anthropics/skills GitHub repository, handles scanned PDFs with OCR (optical character recognition, which reads text from images). The PDF is converted to images first, and then each page image is read. This requires `pip install pytesseract pdf2image`.

```python
import pytesseract
from pdf2image import convert_from_path

images = convert_from_path('scanned.pdf')

text = ""
for i, image in enumerate(images):
    text += f"Page {i+1}:\n"
    text += pytesseract.image_to_string(image)
    text += "\n\n"

print(text)
```

`convert_from_path('scanned.pdf')`, from pdf2image, turns the PDF into images. `pytesseract.image_to_string(image)` runs OCR on each one. The loop puts a page number above each block of text, so the archivist can match the output to the scanned pages.